**Human approval decisions and API request events in Cowork**

Human approval decisions and API requests and errors are two categories of event in Claude Cowork's OpenTelemetry monitoring, offered on Team and Enterprise plans. Approval data states whether each tool action was approved by the user, rejected by the user, or initiated automatically based on existing permissions. API data is reported per request and gives the model, token counts, estimated cost, duration, and any errors returned.